**I've been building automations for years and I like to see how things are wired. If I have Claude set one up through the Make plugin, I assume I can still open it and edit it afterwards. Is that correct?**

That is correct, according to the Make plugin's listing in the Claude marketplace. The plugin turns recurring work spotted in Claude into Make automations and AI Agents, and the listing says of the results: "Everything stays visible in Make's visual landscape, so you can inspect and change it anytime." By that description, an automation or agent you build from Claude Chat, Cowork, or Claude Code remains viewable in Make, where you can examine it and modify it whenever you choose.